People paste anything into a genealogy site's "summarize this family letter" box, from a postcard to a hundred-page diary. The developer learns how large a request was only after sending it. She also keeps the Claude model names in a config file that she copied by hand.

Two Claude API endpoints replace the guesswork. The Token Counting API counts the tokens in a message before it is sent, which helps manage both costs and rate limits:

```http
POST /v1/messages/count_tokens
```

With that count, her code can decide what to do with a huge diary before calling Claude.

The Models API lists the available Claude models along with their details:

```http
GET /v1/models
```

Her code can read that list in place of the hand-copied config file. Both paths are relative to `https://api.anthropic.com`.